Setup for a municipal library's book-recommendation bot was split between two engineers, and each assumed the other had finished it. The bot runs on Claude Models on Google Cloud (Anthropic managed). Now the request for a list of open safety matters returns 404, and opening a flagged chat returns 403.

Both symptoms lead to one remedy: compare the setup with each step of the Safety Cases API's "Get access" procedure. That check applies when listing Safety Cases returns a 401, 403, or 404 error. It also applies when a message read (a request to read a flagged message) returns 403 on Claude Platform on AWS or Claude Models on Google Cloud (Anthropic managed). The two engineers should go through the steps together and skip none. On Claude Platform itself, a 403 on a message read has different checks, centered on the access token for flagged messages.